**Late in huge sessions the work gets thinner. What's causing it?**

*Claude Fable 5 starts strong, but in very long sessions it sometimes cuts its own work short. Once it suggested I start fresh.*

Check whether your harness, the code that runs the model's loop, shows Claude a countdown of remaining tokens. That is the most frequent trigger for this occasional Claude Fable 5 behavior, which can appear as trimmed work, a proposed new session, or an offer to summarize and hand off. The better fix is to stop surfacing explicit context-budget counts wherever you can. When the harness has to display them, a reassurance helps:

```text
You have ample context remaining. Do not stop, summarize, or suggest a new session on account of context limits. Continue the work.
```